**Wiping everything versus resetting one part**

Two different goals come up when editing how an agent delegates in the Claude Managed Agents beta: discarding the whole setup, or returning a single setting to its default. The same value serves both, and its position decides which one happens. For a single setting such as `workflows`, put `null` on that setting within the block. For the whole setup, put it on the field, as `"multiagent": null` in JSON or as follows in Python:

```python
client.beta.agents.update(agent.id, multiagent=None)
```